**Design note: one PHP script, two HTTP clients for a Claude Managed Agents session**

A PHP program that talks to a Claude Managed Agents session does two kinds of work. It posts events to the session, and it listens to the session's server-sent event (SSE) stream, which is open-ended. Both calls sit under the SDK's beta namespace, `$client->beta->sessions->events`, but they need different transports.

*Listening.* The buffered PSR-18 client that PHP uses by default never returns on this stream. The design therefore gives `streamStream()` its own transporter, meaning the HTTP client that carries the request: a Guzzle client built with `'stream' => true`. It is supplied per call through `requestOptions`.

*Posting.* `send()` stays on the default client, as do the other non-streaming calls. Its first argument is the session ID, and the named argument `events` takes an array of event objects.

*Order.* The stream reports only what happens after it has opened, so `streamStream()` runs before the `user.message` event goes out.

```php
$streamingClient = new GuzzleHttp\Client(['stream' => true]);

$stream = $client->beta->sessions->events->streamStream(
    $session->id,
    requestOptions: ['transporter' => $streamingClient],
);

$client->beta->sessions->events->send(
    $session->id,
    events: [
        [
            'type' => 'user.message',
            'content' => [['type' => 'text', 'text' => 'Review the auth module']],
        ],
    ],
);

foreach ($stream as $event) {
    // handle each event; break when the loop is finished
}
$stream->close();
```

The object returned by `streamStream()` is consumed with an ordinary `foreach`, and `$stream->close()` follows the loop. Guzzle is installed with the SDK: `composer require "anthropic-ai/sdk" "guzzlehttp/guzzle"`.